**Telling the Claude API which destination to test**

An ID that begins with `tdst_` identifies a telemetry destination in the Claude API. To run a test against a particular destination, the caller places that string in the URL, between `telemetry_destinations/` and `/test`. In the beta Test a Telemetry Destination endpoint this segment is the single path parameter, and its name is `destination_id`.